**Q: If I'm already forcing a tool call with `any`, a system prompt is redundant, right?**

Not quite. In the Claude API, `tool_choice={"type": "any"}` makes a tool call mandatory, but Claude still decides which tool to use. The Python SMS chatbot in the Claude Cookbook "Tool choice" notebook (published May 15, 2024) guides that decision with this system prompt:

```python
system_prompt = """
All your communication with a user is done via text message.
Only call tools when you have enough information to accurately call them.
Do not call the get_customer_info tool until a user has provided you with their username. This is important.
If you do not know a user's username, simply ask a user for their username.
"""
```

`get_customer_info` is the bot's customer lookup tool. The example runs on `claude-haiku-5-5`; Claude Opus 5.5, Claude Sonnet 5.5, and Claude Fable 5.1 reject `any` with a 400.